To keep a scheduled cleanup job from ever getting stuck, a developer at a car-wash franchise wrote a handler that says yes to anything the agent asks permission for. The job runs on a timer and no person looks at it.

That handler needs to change. Under the Claude Managed Agents `auto` permission policy, which requires Go SDK 1.72.0 or later, a tool call can pause and wait for approval. The application's event loop, the code that reads the session's streamed events, has to be able to answer those paused calls. For a run that nobody is watching, the answer is `deny`. Replying `allow` to every paused call should never be done. The policy itself is chosen on the agent's toolset:

```go
PermissionPolicy: anthropic.BetaManagedAgentsAgentToolsetDefaultConfigParamsPermissionPolicyUnion{
    OfAuto: &anthropic.BetaManagedAgentsAutoPolicyParam{},
},
```